A price-comparison site runs an agent that fetches listings from three partner APIs. While reading firewall logs, the developer notices that the machine executing the agent's tools can connect to any address on the internet. He wonders whether Claude Managed Agents is supposed to limit that.

For self-hosted sandboxes (beta), in which tools run on infrastructure you operate, the limit has to come from him. The sandbox's network access is set by your own VPC and firewall rules. If those rules put no restriction on egress, meaning outbound traffic, a compromised tool execution can reach arbitrary external hosts.

The fix is in his network configuration. He lists the endpoints that his tools require, such as the three partner APIs, allows outbound traffic from the sandbox to those, and blocks everything else.